**How to limit Claude Code to the official Anthropic plugin marketplace**

**Step 1: set the allowlist.** In `managed-settings.json`, use `strictKnownMarketplaces`, the key that restricts which marketplace sources users can add, and list only the official repository:

```json
{
  "strictKnownMarketplaces": [
    { "source": "github", "repo": "anthropics/claude-plugins-official" }
  ]
}
```

**Step 2: know what happens automatically.** Where the official marketplace is already registered, Claude Code keeps it available. On a fresh machine, Claude Code registers it the first time someone starts an interactive terminal session. The official marketplace is the only one that gets this automatic registration, and it gets it only when the allowlist allows it. If you later allowlist another marketplace and set nothing else, users add that one themselves with `/plugin marketplace add`.

**Step 3: find the machines that were skipped.** Automatic registration most commonly misses three groups:

* Non-interactive environments that run before the machine's first interactive terminal session.
* Machines that have used Claude Code only through the VS Code extension.
* Machines that already ran an interactive terminal session while a policy blocked the marketplace, such as the lockdown produced by an empty `strictKnownMarketplaces` array. Claude Code records the blocked attempt and does not retry once the policy changes.

**Step 4: register it on those machines.** One option is to add the marketplace to `extraKnownMarketplaces`, the key that registers missing marketplaces, in the same `managed-settings.json`. Claude Code then registers it automatically. The other option is to run this command:

```
claude plugin marketplace add anthropics/claude-plugins-official
```